The `office_agent_` prefix marks Claude in Office activity in the Claude API's Get Activity Summaries endpoint (`GET /v1/organizations/analytics/summaries`). `office_agent_daily_active_user_count` is the number of users active on the requested day, `office_agent_weekly_active_user_count` covers a 7-day rolling window, and `office_agent_monthly_active_user_count` covers a 30-day rolling window. All three are omitted while the per-product breakdown is not enabled for the organization. Calling the endpoint requires a Claude Enterprise plan and an API key with the `read:analytics` scope.